**`"*"` in `allowedEgressHosts`**

`"*"` as an entry in `allowedEgressHosts` turns off network filtering in the advanced file analysis sandbox, the isolated local VM where Claude runs code during Chat in Claude Desktop on third-party (3P). Sandbox commands can then reach any host. Because those commands run without an approval prompt by default, and can upload what the sandbox reads or run what they download, the wildcard extends that exposure to every host. Sandbox network access needs Claude Desktop 2.42304.0 or later.